**Q: We're moving our app off a deprecated ORM, and it's far too big for one Claude Code session. How would a project handle it?**

A build or migration bigger than a session is a case that Claude Code Projects (public beta on Pro, Max, Ultra, Team, and Enterprise plans) suits well. State the goal in the project conversation, for example "Move the app off the deprecated ORM" or "Build what `docs/spec.md` describes."

The work splits into threads, separate sessions that each take a part. Decisions that you ask Claude to remember early on reach the later cloud threads. When the spec changes or you find bugs during the build, those go into the same conversation.